`x-ads-attribution` is a skill in X Ads - Automations.app, a Claude marketplace plugin of read-only skills for X Ads (Twitter Ads). It tells Claude to create a side-by-side ledger with ten items: dates, currency, event, date basis, click/view windows, models, coverage, deduplication, revenue and maturity. The skill also has Claude show two sets of results, the conversions that X attributes and the results observed on the site or in the CRM.